**Valid replacement values for `max_list_cost`**

`max_list_cost` sets the cap of a session budget in Claude Managed Agents, which is in beta. The budget's amount is expressed in cents, so "500" means $5. When an update replaces the cap on a session that has a budget, the new value may be above or below the current cap. One bound applies: the replacement must be strictly greater than the list cost the session has already consumed. A value equal to the consumed list cost does not qualify.